**New to this: what do I have to create at our identity provider for Claude Desktop gateway SSO, and what's the one field I can't skip?**

Create an app registration for the desktop app as a public client that uses PKCE (Proof Key for Code Exchange). Its OAuth client ID goes in `clientId`, the required string in the `inferenceGatewayOidc` object of Claude Desktop on 3P (third-party deployments).

You must also register the redirect URI for the flow chosen by `inferenceGatewayOidcAuthFlow`. For the default `browser` flow that is `http://127.0.0.1:<port>/callback`, or `http://127.0.0.1/callback` for Microsoft Entra. The `broker` flow needs Microsoft Entra ID and has its own redirect URIs for the Entra ID application. Both keys are deprecated in favor of `inferenceIdpOidc` and `inferenceIdpAuthFlow`, but they keep working with no end date.